A QA engineer is writing a test fixture for code that parses agent session lists from AWS. Her first draft filled every field with a string, so it never exercised the empty cases.

A realistic session from List Sessions for Managed Agents on Amazon Bedrock (beta) includes nulls. In the example 200 response, these fields read:

```json
{
  "archived_at": null,
  "created_at": "2026-03-15T10:00:00Z",
  "resource_arn": null,
  "status": "idle",
  "updated_at": "2026-03-15T10:00:00Z"
}
```

`archived_at` is null when the session is not archived. `resource_arn` is the ARN of the session itself, not of an IAM role, and it is null for a session created without one. `created_at` and `updated_at` are date-time strings. The example's `status` is `"idle"`, and her fixtures can also cover `"rescheduling"`, `"running"` and `"terminated"`.